An engineer at an online furniture retailer has sketched a nightly job. It would scan the bucket behind the retailer's Claude-based shopping assistant for transcripts stored under the wrong encryption key or written over an existing name.

The Enterprise Frontier Safeguards (EFS) CloudFormation template for a customer-held Amazon S3 bucket already sets both conditions on the write itself. A transcript `s3:PutObject` under `transcripts/*`, made with source identity `anthropic-efs-transcripts`, is allowed only on these terms:

```yaml
Condition:
  StringEquals:
    aws:SourceIdentity: anthropic-efs-transcripts
    s3:x-amz-server-side-encryption: aws:kms
    s3:x-amz-server-side-encryption-aws-kms-key-id: {"Fn::GetAtt": [RetentionKey, Arn]}
  "Null":
    s3:if-none-match: "false"
```

The request has to ask for SSE-KMS (server-side encryption with a KMS key) and give the full ARN of the stack's key, so each transcript is encrypted under that key. It also has to carry `If-None-Match`, which makes S3 refuse a write onto a name already in use.